**Which installation route fits you? A decision guide for the single-cell-rna-qc skill**

The single-cell-rna-qc skill, which lets Claude run quality control on single-cell RNA-seq data, was built for data scientists, single-cell genomics researchers, computational biologists and bioinformaticians who work with that kind of data. Every route to it begins with downloading the skill's ZIP file. What you do next depends on the product you use and, in Claude.ai, on your role.

**You work in Claude Code.** Unzip the file locally. Create a folder named `single-cell-rna-qc` within `~/.claude/skills/` on your own computer and extract the download there, so that the skill's `SKILL.md` file sits at `~/.claude/skills/single-cell-rna-qc/SKILL.md`.

**You use Claude.ai as an individual.** Upload the zip file. Open skills in Claude, select Add, pick the upload option, and then choose the skill zip file that you downloaded.

**You are an Organization Owner on a Team or Enterprise plan.** Upload the zip file at the organization level in Claude.ai. First confirm in Organization settings that skills and code execution are both switched on. Then open your organization's skills and plugins, select the add button at the top, and upload the file.

| Situation | What happens to the ZIP | Where it goes |
|---|---|---|
| Claude Code | Unzipped | `~/.claude/skills/single-cell-rna-qc/` |
| Claude.ai, individual user | Uploaded | Skills in Claude, through Add |
| Claude.ai, Organization Owner (Team or Enterprise) | Uploaded | The organization's skills and plugins |